Beekeepers log hive inspections through a voice assistant, walking between hives for several minutes at a time. The developer resends the same long conversation after each walk and wants to list every way of avoiding full price for it.

Prompt caching on the Claude API stores the unchanged start of a prompt, the prefix, so that later requests read it cheaply. Anthropic compared three settings for paused sessions on Claude Fable 5.1 and Claude Fable 5.2:

- The 5-minute cache.
- The 1-hour cache.
- The 5-minute cache kept warm by keep-alive requests.

To build the third, the app sends the same prefix again with `max_tokens: 0` every 4 minutes during a pause. The 4 minutes are measured from when the previous request started, not from when its response finished. Which setting cost least depended on the pause pattern, so the developer should measure the real gaps first.